Moving the working out of the reply and into thinking costs roughly no extra output on Claude Sonnet 5.5 when JSON is requested in the prompt instead of through structured outputs. Left alone, the model tends to reason in its text and close with the JSON, which is usually correct but trips any parser expecting pure JSON. Parsing the last JSON value handles that shape. To get the JSON nearly always on its own, at about the token total of `high`, use adaptive thinking at `xhigh` effort.